Subject matter experts (SMEs) will not read every final diff in an agent-driven modernization, yet their judgment remains the scarce input. A small number of their hours can cover the riskiest work if they can jump directly to changes in the highest-risk tiers and to the agent decisions flagged inside each one. Reviewers should also help shape the output format, settling which details speed review and which signals are most trustworthy, then look at early samples while the workflow is being built in Step 5. This advice is from Anthropic's "How to prepare for AI-driven code modernization projects."